**`ToolInputSchemas`: MCP, task, cron and other members**

`ToolInputSchemas`, the union of built-in tool input types that the TypeScript Agent SDK exports from `@anthropic-ai/claude-agent-sdk/sdk-tools`, covers more than file and shell tools. Its members include these groups:

- MCP: `McpInput`, `ListMcpResourcesInput`, `ReadMcpResourceInput`, `ReadMcpResourceDirInput`, `RefreshMcpToolsInput`
- Tasks: `TaskCreateInput`, `TaskGetInput`, `TaskListInput`, `TaskStopInput`, `TaskUpdateInput`
- Cron: `CronCreateInput`, `CronDeleteInput`, `CronListInput`
- Plan mode and worktrees: `EnterPlanModeInput`, `ExitPlanModeInput`, `EnterWorktreeInput`, `ExitWorktreeInput`
- Others: `ArtifactInput`, `ProjectsInput`, `PushNotificationInput`, `RemoteTriggerInput`, `ReportFindingsInput`, `ScheduleWakeupInput`, `ShowOnboardingRolePickerInput`, `WorkflowInput`